**Keeping an unattended Claude CI job bounded**

A Claude Code run in GitHub Actions has nobody watching it, so it needs a permission mode that never pauses for an answer, a hard limit on the agent loop such as `--max-turns 5`, and only the tools its task requires. A reporting job, for instance, gets read-only tools:

```yaml
claude_args: |
  --allowedTools "mcp__github__list_commits,mcp__github__list_issues"
```

This tuning is written as CLI arguments, which `anthropics/claude-code-action@v1` hands directly to Claude Code through its `claude_args` input.